**Reconstructing block history from the Activity Feed**

Working out when a Claude Enterprise organization blocked or unblocked a connector from requests takes inference, because the Compliance API's Activity Feed entry makes no mention of the block. Placing one looks like a denial, with `decision` reading `dismissed`. Lifting one, with no other action attached, looks like an approval that reached no waiting members: `approved`, and `0` in `resolved_count`. Both are logged as `admin_connector_request_resolved`.